# Code review: accumulating an async Claude stream in Java

**Submitted code.** The author uses the Anthropic Java SDK to stream a response asynchronously, print its text, and build a final `Message`. `client` is an `AnthropicClient`, `createParams` is a `MessageCreateParams`, and `IO.print()` is JDK 25 output.

```java
MessageAccumulator messageAccumulator = MessageAccumulator.create();

client.async().messages()
    .createStreaming(createParams)
    .subscribe(event -> messageAccumulator.accumulate(event).contentBlockDelta().stream()
        .flatMap(deltaEvent -> deltaEvent.delta().text().stream())
        .forEach(textDelta -> IO.print(textDelta.text())));

Message message = messageAccumulator.message();
```

**What is right.** `MessageAccumulator`, in `com.anthropic.helpers`, is the proper helper: it records each streaming event and produces a `Message` resembling the non-streaming result. For async streams its place is inside `subscribe()`, where `accumulate(event)` is chained straight into `contentBlockDelta()`.

**Requested change.** Async streaming does not block the current thread, so nothing here waits for the stream to end before `message()` is called. Wait on the completion future first:

```java
client.async().messages()
    .createStreaming(createParams)
    .subscribe(event -> messageAccumulator.accumulate(event).contentBlockDelta().stream()
        .flatMap(deltaEvent -> deltaEvent.delta().text().stream())
        .forEach(textDelta -> IO.print(textDelta.text())))
    .onCompleteFuture()
    .join();

Message message = messageAccumulator.message();
```

**On failures.** To react to a failed stream in a callback, chain `.whenComplete((unused, error) -> ...)` onto `onCompleteFuture()` and treat a non-null `error` as failure. The other option is to subscribe with a `new AsyncStreamResponse.Handler<>()`, putting the per-event work in `onNext(RawMessageStreamEvent chunk)`. Its `onComplete(Optional<Throwable> error)` method gets an empty `Optional` when the chunks have run out and a present one when something went wrong.